`superdesign` is the skill included in the Superdesign plugin for Claude, shown under "What's included" on the plugin's marketplace page. Its description says that it designs or redesigns frontend UI, presentations and graphics on the Superdesign canvas "with a choice of leading AI models". The same description says to use the skill whenever the user wants to design things such as a page, feature, flow or slide deck.